An individual has asked a company to delete their data, and Aisha, who handles privacy and compliance there, worries about letting the reply date slip. This is a data subject request (DSR): a request for access, deletion or correction. She runs `/legal-response dsr` from Anthropic's Legal Productivity Plugin, which drafts replies from templates.

The skill gives Claude two instructions about timing. In general, Claude is to track response deadlines and offer to set calendar reminders. For regulated responses, with DSRs and subpoenas named, the rule is firmer: "always note the applicable deadline and regulatory requirements". Aisha should therefore see both stated with her draft, along with an offer of a reminder.

The plugin does not provide legal advice. Its default playbook examples reflect U.S. positions, so teams under other legal systems must customize the playbook before relying on its analysis.